Changing several issues in one request is done in the Canopy app with a PUT to `/issues/bulk`, whose response is an array of issues. Posting a comment on an issue is a POST to `/issues/:id/comments`, answered with a `CommentSchema` object. Their Zod body schemas are `BulkUpdateIssuesSchema` and `CreateCommentSchema`:

```typescript
bulkUpdate: { method: 'PUT', path: '/issues/bulk', body: BulkUpdateIssuesSchema, response: z.array(IssueSchema) },
addComment: { method: 'POST', path: '/issues/:id/comments', body: CreateCommentSchema, response: CommentSchema },
```

Both routes, `bulkUpdate` and `addComment`, appear in `shared/src/endpoints.ts` as specified by the Canopy build plan in the archived anthropics/riv2025-long-horizon-coding-agent-demo repository.